Suppose an application built on the Claude API has a language picker, and a user selects Japanese but then types a question in English. If the selection is never sent, Claude is left to infer the response language from that English message. The better approach carries the user's choice into the request explicitly. The application should fill the chosen language into the text of the system prompt, which holds the instruction steady on every turn.